"Getting started" is the opening section of the Claude Academy course "AI Capabilities and Limitations". It contains three lessons: "Intro to AI Capabilities and Limitations", "What We Mean by AI" and "How AI Gets Its Character". The course's first core topic section, Next Token Prediction, comes directly after these three.